**Q: I post on LinkedIn fairly often and would like to turn some of that into op-eds. Does the Content Studio plugin have anything for mining my posts for topics, and how far back does it look?**

It does. The `brainstorm-opinion` skill in TechWolf's Content Studio plugin generates opinion piece ideas from recent LinkedIn posts, and its window is the last 30 days.

The listing on the Claude marketplace gives three occasions for using it: finding opinion topics, brainstorming article ideas, and cross-pollinating content between LinkedIn and opinion pieces. The third matches your plan. The similarly named `brainstorm-linkedin` skill does something else: it produces LinkedIn post ideas from external files, URLs and research. Once you have a topic, `write-opinion` is the skill that writes or develops the piece.